**Q: How do I set up Claude Code for performance work, and what does it do?**

Claude Code is an agentic coding tool that runs in the terminal. Anthropic's article "Optimize code performance quickly," dated October 6, 2025, says it integrates with your development environment, analyzes project-wide performance patterns, and directly implements optimizations across multiple files. The article's instructions are to install it with npm:

```
npm install -g @anthropic-ai/claude-code
```

Then launch it in your project:

```
claude
```

Once it is running, you can start asking Claude about ways to optimize your code.